**Thinking settings in the inventory agent**

`thinking={"type": "adaptive", "display": "summarized"}` is the setting that switches on thinking in Anthropic's inventory agent tutorial for the Claude API. The `type` value selects adaptive thinking, and the `display` value gives thinking blocks text that the program can print. The Python request pairs it with `claude-opus-5-6` and `max_tokens=16000`; `SYSTEM`, `get_record` and `messages` are the system prompt, the tool definition and the history.

```python
response = client.messages.create(
    model="claude-opus-5-6",
    max_tokens=16000,
    thinking={"type": "adaptive", "display": "summarized"},
    system=SYSTEM,
    tools=[get_record],
    messages=messages,
)
```